A nursing student knew what she wanted to read about, but she did not know the terms specialists used for it, so her keyword searches kept missing relevant papers.

The OpenAlex connector for Claude, which searches the OpenAlex index of scholarly research, offers two ways in. One is keyword search with Boolean operators, useful when the vocabulary is known. The other is semantic search: the user describes what they are looking for in a sentence, and the connector finds papers that match the meaning. The student can write her question as a plain sentence and let semantic search do the matching. Once she has a good paper, the connector can trace who cites it and what it builds on, leading her both to later work and to the earlier studies behind it.